**Async tools in the Anthropic C# SDK**

Async tools arrived in version 13.19.0 of the Anthropic C# SDK on 2026-12-09. The feature brought three additions: a `status` field on tool results, a tool named `wait_20261101`, and `capabilities.async_tools`. Managed Agents received related changes in that release. Sessions and deployments gained `async_tools`, and custom tools gained `permission_policy`.